**Side by side: buffered and fine-grained tool streaming in the Claude Messages API**

Claude's API streams a user-defined tool's input in one of two ways. Standard buffered streaming applies when `eager_input_streaming` is omitted, unless the request sends the `fine-grained-tool-streaming-2025-05-14` beta header. Fine-grained streaming applies when the field is `true`, and it is available on every model.

| Aspect | Buffered | Fine-grained |
| --- | --- | --- |
| Server handling of a parameter value | Buffered and validated before sending | Sent as generated, unvalidated |
| Events carrying the input | `input_json_delta` | `input_json_delta` |
| Client assembly steps | The three steps below | The same three steps |
| Joined string | Built from validated values | Might not be valid JSON |

Assembly code therefore carries over untouched:

1. `content_block_start` with `type: "tool_use"`: set `input_json = ""`.
2. Each `content_block_delta` with `type: "input_json_delta"`: run `input_json += event.delta.partial_json`.
3. `content_block_stop`: parse the string, with a guard for invalid JSON.

The difference between the modes lies in what step 3 may assume. Once validation is gone, a failed parse is an outcome to plan for.

Truncation is one source of trouble. A response whose stop reason is `max_tokens` can end midway through a parameter, so the application reads the stop reason and chooses between retrying with a higher `max_tokens` and repairing the partial input.

Input that remains invalid or incomplete cannot be passed to the tool. The application instead tells Claude about the failure through a `tool_result` block whose `is_error` is `true`.

Strict tools add one exception. Their input can arrive in larger parts or all at once at the end of the call, even in fine-grained mode, and the block can stay open with its input cut short. Run such a tool only when the stop reason is `tool_use`. A call left open gets no error result and is dropped from the next request.